The concierge bot for a boutique hotel chain is nearly finished, and its developer asks the IT lead who must approve live internet lookups and whether the company can confine them to certain sites.

Claude's web search tool needs no approval step. It is on for an organization until an administrator turns it off in the Claude Console under Settings > Capabilities (platform.claude.com/settings/capabilities). That page also lets the administrator restrict the domains that web search may use.

The bot's error handling should cover the disabled case. A Messages API request that lists web search in `tools` while the feature is off is rejected with a 400 `invalid_request_error` stating that web search is not enabled. This failure does not arrive as an error code inside a search result, so code that only inspects result blocks will miss it.